A contractor deploys a museum's MCP server behind a load balancer, and the rate limiter stops telling callers apart: the address it reads is not the real client's. He needs the server to read the forwarded address correctly.

The abuse-protection reference in the `build-mcp-app` skill of Anthropic's `mcp-server-dev` plugin explains the cause. `req.ip` only honours the `X-Forwarded-For` header if `app.set('trust proxy', N)` is set, and the value must match the deployment's topology. The reference says to set it to the exact number of trusted hops:

```ts
app.set('trust proxy', 1) // behind a single load balancer
app.set('trust proxy', 2) // behind Cloudflare → origin load balancer
```

Only one of these lines belongs in a given server. With the museum's single load balancer, the contractor uses `1`. He should not reach for `true`, which the reference says never to use in production.